**Claude Fable and Claude Haiku: advisor tool support on Anthropic-managed Google Cloud**

Claude Fable 5.2, Claude Fable 5.1 and Claude Fable 5 are supported models for the advisor tool on Claude Models on Google Cloud (Anthropic managed). Claude Haiku 5.5 and Claude Haiku 4.5 are supported there too. With this tool, a faster executor model consults a higher-intelligence advisor model while generating. On this platform the support is in beta and comes through the Messages API.